**I pointed my deployment at a working environment after an `environment_archived_error`. It notices and starts firing again by itself, right?**

Not by itself; one step remains. When a trigger of a Claude Managed Agents scheduled deployment (beta, header `managed-agents-2026-04-01`) fails on an archived environment, an archived vault or a vault that can't be found, it records a failed run and pauses the deployment. Recovery has two parts:

1. Resolve the cause, either by fixing the referenced resource or by updating the deployment to reference another one. You've done this.
2. Unpause the deployment, shown here in Python:

```python
client.beta.deployments.unpause(deployment.id)
```

The same order applies to `vault_archived_error` and `vault_not_found_error`. Scheduling resumes at the next occurrence, and firings missed during the pause are not backfilled.